Reviewing a junior colleague's pull request, a tech lead named Omar notices that a credential has been pasted into the React Native code of their real-estate video tour app. It is the Zoom Video SDK secret, and he needs to explain what should be done differently.

He points to the security baseline in the React Native Video SDK setup guide of the Zoom plugin, a partner-built plugin in Anthropic's knowledge-work-plugins GitHub repository. It sets three rules:

- Keep the Video SDK secret out of the mobile app.
- Use short-lived JWTs (JSON Web Tokens) per session or user context.
- Validate incoming session inputs server-side.

The pull request breaks the first rule. Omar asks for the secret to be removed from the app and for tokens to come from a backend JWT signing endpoint, which the guide says to implement before session join. The session inputs get validated on the server as well.